**Our customer says their balance is above zero, so credit can't be the reason for `402 linked_organization_spend_limit_reached`, right?**

It still can be. In linked billing on the Claude API (beta), which charges your OAuth app's requests to a customer's Claude organization, some credits can't pay for those requests. A balance above $0 USD therefore doesn't rule out this error.

Timing matters as well. A credit purchase can take some time to apply, so a request sent soon after one may be refused with the same code, and you should try again later. The customer's spend cap for your app and their organization's monthly spend limit also produce this code, and the response doesn't say which cause applies.